# Questions and Answers: Improving a Claude Code Plugin Skill

These answers follow the skill-development skill in Anthropic's plugin-dev plugin.

**When do requests for improvement tend to arrive?**
Users often ask right after using a skill, when they have fresh context of how it performed.

**What is the process for revising a skill?**
Step 6 of the skill creation process, "Iterate", begins with using the skill on real tasks. The author notices struggles or inefficiencies, identifies how `SKILL.md` (the skill's required file) or its bundled resources should be updated, and then implements the changes and tests again.

**How must the frontmatter description be phrased?**
Third person is required:

```yaml
description: This skill should be used when the user asks to "create X", "configure Y"...
```

Wordings such as "Use this skill when you want to create X..." and "Load this skill when user asks..." are incorrect.

**Which skills show strong triggers?**
Three plugin-dev skills are cited as best-practice examples of strong triggering and of progressive disclosure, meaning a lean `SKILL.md` with detail in `references/`. Triggers for hook-development include "create a hook" and "add a PreToolUse hook". Those for agent-development include "create an agent" and "agent frontmatter". For plugin-settings they are "plugin settings", ".local.md files" and "YAML frontmatter".

**What else do those three contain?**
In hook-development, a 1,651-word `SKILL.md` comes with 3 `references/` files, 3 `examples/` of working hooks and 3 `scripts/` utilities. The agent-development skill pairs a 1,438-word `SKILL.md` with complete agent examples and references that include the AI generation prompt from Claude Code. Working parsing scripts appear in plugin-settings, whose references show the real implementations multi-agent-swarm and ralph-loop.